Zoom's webhook signature covers the raw request body, so a signature check needs that original text available. The partner-built Zoom plugin's REST + webhooks example, written with Express, captures it during JSON parsing: the `verify` callback of `express.json` receives the buffer `buf` and calls `buf.toString('utf8')`. The signature message later reads the saved string from `req.rawBody`.

```js
req.rawBody = buf.toString('utf8');
// later, when checking the signature:
const msg = `v0:${ts}:${req.rawBody || ''}`;
```